Two sister breweries, each with its own Claude organization, both subscribe to a tasting-notes generator, but only the first has linked its organization for billing. The developer wonders whether the first brewery's access token could cover the second brewery's requests for now.

It can't. In Claude Platform OAuth, the reach of an access token is set by its connection, the record of a link to your app. A customer's connection ties that customer's Claude organization to one of your user profiles, and its access token can bill only that customer. The second brewery needs a connection of its own. Having a brewer sign in with a Claude account doesn't close the gap either, because that creates a sign-in connection, whose access token can't bill anyone.

Claude Platform OAuth is a Beta Service, so this behavior can change and might not be suitable for production use.